`anthropic-priority-input-tokens-*` and `anthropic-priority-output-tokens-*` are two groups of three Claude API response headers, each with a `limit`, `remaining` and `reset` member. They report on Priority Tier capacity (legacy, existing commitments only) and come back on `service_tier="auto"` requests to a model that has a commitment. Limit and remaining values are numbers; reset values are timestamps.

```text
anthropic-priority-input-tokens-limit: 10000
anthropic-priority-input-tokens-remaining: 9618
anthropic-priority-input-tokens-reset: 2025-01-12T23:11:59Z
anthropic-priority-output-tokens-limit: 10000
anthropic-priority-output-tokens-remaining: 6000
anthropic-priority-output-tokens-reset: 2025-01-12T23:12:21Z
```